The `container.skills` field connects a Claude Messages API request to Agent Skills, the packaged instructions and resources that extend Claude. Each Skill listed there is identified by two values, its `type` and its `skill_id`. Filling in the field is only half of the setup. The request must also include the code execution tool, because the Skills run inside that tool's container.